**Q: Got added to a second Claude Console workspace this morning. What's the clean way to reach it from `ant` while keeping my current login?**

A: Sign in again under a new named profile. The token from an interactive `ant` sign-in is scoped to one workspace at most, so every additional workspace gets a profile of its own. If the name doesn't exist yet, the sign-in creates it:

```bash
ant auth login --profile other-ws
```

This step is interactive, and you pick the other workspace in the browser. If you know its ID, skip the picker:

```bash
ant auth login --profile other-ws --workspace-id wrkspc_01...
```

The sign-in makes `other-ws` the active profile, so run `ant profile activate default` afterward if `default` is your day-to-day profile.